Surveyors at a civil engineering firm upload site documents to claude.ai, and the firm already tags documents with Microsoft Purview sensitivity labels. A developer wants uploads accepted or refused by label, and is about to promise the IT director that every file will be screened.

File checks fit the goal, but that promise is too broad. They are a beta part of Inference hooks for Claude Enterprise organizations, and they cover only some of the files members upload on claude.ai. They also miss other ways content reaches Claude.

With **Check files** on, a `file` event fires for a covered file before it is stored, and the firm's AI security server, the HTTPS service that returns verdicts, allows or denies it. The server receives the file's details, and label checks work without **Send file content**. The whole file is sent only if an Owner turns that setting on.